An online sticker shop wants Claude Opus 5.6 to suggest search keywords for each design. Artists submit PNG, GIF and WebP files, and the developer has started writing a step that converts everything to JPEG, assuming that nothing else will be accepted.

Format alone doesn't call for that conversion. The Claude Messages API supports four media types for images:

- `image/jpeg`
- `image/png`
- `image/gif`
- `image/webp`

All three of the artists' formats are on the list. When a sticker is sent as base64-encoded data, its type goes in the `media_type` field of the image block's `source`:

```python
sticker_block = {
    "type": "image",
    "source": {"type": "base64", "media_type": "image/webp", "data": image_data},
}
```

In this Python dictionary, `image_data` is the encoded file as a string. The shop needs a converter only for uploads in a format outside those four.